January 21, 2027 is the date when skills from MCP servers become on by default for Team and Enterprise plans. An organization on one of these plans that prefers to keep them off in Claude Code must act earlier and deploy a managed setting. The setting covers all MCP servers apart from claude.ai connectors. Its name is `disableDirectMcpSkills`, and the value that keeps the skills off is `true`.

```json
{ "disableDirectMcpSkills": true }
```